Halfway through preparing a port of his lab's simulation code, a research engineer named Anders keeps adding paragraphs to his launch instructions: how to treat this construct, what to do with that one. The instructions now run to several pages, and he asks a colleague whether that is normal.

She points him to the Claude Code Migration Kit, whose translation kickoff prompt, `prompts/04-translation-kickoff.md`, says it is deliberately short. The kit's reasoning is that by Step 3, the translation step, "the rulebook is the prompt". The rulebook is `RULEBOOK.md`, which every agent reads. The kit turns this into a test: "if your kickoff needs to be longer than this, your rulebook isn't done." By that measure, Anders's growing launch text signals unfinished rules, and the work left to do is in `RULEBOOK.md`.